Content preservation is the rare case in which Anthropic keeps specific customer content beyond the standard retention window. One example is severely harmful content, confirmed by a safety review, that an ongoing investigation needs. Under Claude Platform's Access Transparency, preservation is logged and visible to the customer as a `cmek_preserve` activity on the Compliance API Activity Feed. Human review ordinarily comes first, but the activity is written whether a human reviewer or an automated safety pipeline started the preservation.